A pub quiz authoring tool should underline only the phrases in an answer that a reference text supports. The first version looks up a list of sources on every piece of the reply and throws an error on the opening words.

With the citations feature enabled on a document, a Claude API response divides its `content` into several `text` blocks. Blocks that state a supported claim carry a `citations` list. Connecting words arrive in blocks that have no `citations` field.

```json
{
  "content": [
    {"type": "text", "text": "According to the document, "},
    {
      "type": "text",
      "text": "the grass is green",
      "citations": [{
        "type": "char_location",
        "cited_text": "The grass is green. ",
        "document_index": 0,
        "document_title": "Example Document",
        "start_char_index": 0,
        "end_char_index": 20
      }]
    }
  ]
}
```

The tool prints all blocks in order to form the full answer, checks each for `citations`, and underlines those that have it. The structure applies to Messages API requests on active models such as `claude-opus-5-6`.